**What `accumulate_managed_agents_event` takes and returns**

`accumulate_managed_agents_event` accepts two arguments in the Python SDK: the previous snapshot and the newly arrived event. It folds an `event_start` or `event_delta` from a Claude Managed Agents (beta) stream into an `agent.message` snapshot, a provisional version of the reply that the buffered `agent.message` replaces later. The helper does not key previews by event ID, so the calling code stores snapshots in a dictionary.

```python
previews: dict[str, BetaManagedAgentsAgentMessageEvent] = {}

# for an event_delta
preview = accumulate_managed_agents_event(previews.get(event.event_id), event)
if preview is not None:
    previews[event.event_id] = preview
```